# Reference card: OAuth app settings for connector sign-up in the Claude Console

Connector sign-up lets new users register with Claude while they add your connector. It relies on signing in with Claude, a Beta Service. Three parts of the OAuth app's configuration need attention.

## Redirect URI (**Settings** tab)

| Current state | Action |
|---|---|
| A registered URI already points to your authorization server | Nothing to add |
| No registered URI points there | Add one, then click **Save changes** |

Caution for live apps: a new redirect URI can start a review, which can limit sign-in to test users.

## Who can link (**Settings** tab)

| Current value | Action | Caution |
|---|---|---|
| **Limited to your organization** | Open the app to other people | Members who aren't test users can lose the ability to sign in until Anthropic approves the app |
| **Test users only** | Add your test users | None stated for this step |

## Client authentication (confidential clients)

When the app is a confidential client, two sides have to line up:

- Your authorization server holds a means of authenticating as the app. A client secret is one option. Client assertions from AWS, Google Cloud or Kubernetes are another.
- The app's client authentication is set up to accept that authorization server too, in addition to whatever it accepted before.

## Reading the card together

Two of these changes can affect people who sign in today: adding a redirect URI to a live app, and opening an organization-limited app. In both cases the people at risk of being shut out are those who aren't test users.